# Lab: exercising the result journal without calling Claude

The journal in Anthropic's Python SDK orchestration mode example for the Claude API stores subagent results so that reruns can skip finished work. It is plain Python, so a lambda can stand in for the subagent. The path below is chosen for this lab.

```python
import hashlib, json, os, sys, threading

JOURNAL_PATH = "lab-journal.json"
_journal_lock = threading.Lock()

def _load_journal() -> dict:
    try:
        with open(JOURNAL_PATH) as file:
            return json.load(file) or {}
    except (OSError, json.JSONDecodeError):
        return {}

def journaled(prompt: str, compute) -> str:
    key = hashlib.sha256(prompt.encode()).hexdigest()
    cached = _load_journal().get(key)
    if cached is not None:
        print(f"[journal] cache hit for {key[:12]}", file=sys.stderr)
        return cached
    result = compute()
    try:
        with _journal_lock:
            journal = _load_journal()
            journal[key] = result
            temp = f"{JOURNAL_PATH}.tmp"
            with open(temp, "w") as file:
                json.dump(journal, file)
            os.replace(temp, JOURNAL_PATH)
    except OSError as error:
        print(f"[journal] write failed: {error}", file=sys.stderr)
    return result
```

**Experiment 1: the key.** Call `journaled("Review the parser", lambda: "A")`, then repeat with `lambda: "B"`. The second call returns `"A"`, since nothing but the prompt is hashed. For the same reason, switching the model or effort level inside `compute` goes unnoticed. Add a period to the prompt and you get `"B"`.

**Experiment 2: corruption.** Overwrite the file with `not json`. The loader returns `{}`, so the prompt is computed again and nothing crashes.

**Experiment 3: a failed save.** Point `JOURNAL_PATH` into a directory that doesn't exist. The message "[journal] write failed" appears on stderr, and the computed value is still returned.

**Experiment 4: threads.** Submit twenty distinct prompts from a thread pool and count twenty entries. The lock serializes writers, each writer reloads before adding its entry, and `os.replace` moves the temporary file into place atomically on POSIX and Windows alike.